Memory-consolidation jobs that run asynchronously leave entries in the Claude Compliance API activity feed (`GET /v1/compliance/activities`) at three points: on creation, on cancellation ahead of completion, and on archiving. Such a job is called a Dream, which explains the names of the corresponding activity types: `platform_dream_created` for the first event, `platform_dream_cancelled` for the second, and `platform_dream_archived` for the third.